# Design note: who holds the refresh token

When Claude Desktop on 3P signs in to Microsoft Entra ID, the place where the credential is kept depends on the route that the sign-in took.

**Brokered sign-in.** The OS identity broker, the Microsoft sign-in component that the operating system provides on Windows and macOS, keeps the credential. It renews the credential in the background from the device's primary refresh token. Claude Desktop's own storage contains a reference to the signed-in account and no refresh token. Silent renewal can stop, for example when the device is no longer compliant or when the user's sessions are revoked in Entra, and the app then asks the user to sign in again.

**Fallback to the browser.** An administrator can enable `browserFallback` for LLM gateway and Amazon Bedrock sign-in in Claude Desktop 19.28495.1 or later. A sign-in that falls back can ask for the `offline_access` scope, a request that the broker never makes, so a tenant that requires consent for the scope needs that consent granted. Whatever refresh token Entra ID returns after a fallback is stored by the app. An organization that lets only the broker hold refresh tokens should keep the fallback off.

**Claude Code in the terminal.** The terminal tool doesn't use the broker. An administrator can allow it to sign in with the browser instead, and in that case Claude Code can store a refresh token on the computer.

| Route | Refresh token outside the broker? |
| - | - |
| Claude Desktop, brokered | No, only an account reference |
| Claude Desktop, after a browser fallback | Yes, if Entra ID returns one |
| Claude Code, browser sign-in allowed | Can be stored on the computer |